**Where Team and Enterprise members see usage-credit spending**

Members on Team or Enterprise who want to check their spending of usage credits inside Claude Code have had a row for it since release 2.1.236. A capped row does not wait for the first spend in order to appear; it is displayed at 0% until then. The command that presents this information is `/usage`.